**Halfway through building our agent team, my manager said to keep spend low. What should change in the Managed Agents config?**

Put an explicit `workflows: {"type": "disabled"}` in the `multiagent_20261001` block. On that Claude Managed Agents (beta) type, dynamic workflows are enabled unless you say otherwise. They let the agent launch background runs of many agents, and every agent in a run consumes tokens. Deleting the member won't help, since it falls back to enabled. The roster of subagents can stay. In Python:

```python
multiagent = {
    "type": "multiagent_20261001",
    "subagents": {"type": "enabled", "predefined_agents": [reviewer.id]},
    "workflows": {"type": "disabled"},
}
```

To bring workflows back later, set the member to `{"type": "enabled"}`, add a `system` prompt line that says when to start a run, and give the session a budget.